**Prerequisites for the end-customer ZDR eligibility check**

The end-customer eligibility check on Claude Platform identifies which of your customers may receive zero data retention (ZDR) on certain models. Its prerequisites include these items:

* **Legacy ZDR**, needed if you separate traffic by workspace.
* **A list of your end customers**, giving the legal name and primary domain of each company.
* **A user profile** for every end customer that you mark.

Accepted terms and credentials are required as well.